Which effort should the first pass use when Claude Opus 5.5 failures will be retried at `high`? Anthropic's SWE-bench Pro subset gives three prices. A `high` first pass came to $0.31 USD with 96.9% solved. A `medium` first pass came to about $0.24 USD with 96.0% to 97.1% solved. The least expensive of these escalation policies, at about $0.17 USD, began at `low` effort.